# Migration note: narration that disappeared after a model change

Teams that move a Messages API agent to a different Claude model sometimes find that the short notes between tool calls no longer arrive as text. The agent still calls its tools and still answers, but the interface has nothing to print between steps. Progress updates are the feature for this situation.

**What the response contains.** A progress update is a brief note from Claude about what it found and what it does next. On a model such as Claude Opus 5.6, the note is delivered in a thinking block of its own, positioned immediately ahead of the tool call that it introduces. That block has no text by default, so an interface that renders only text blocks appears silent.

**What to change.** Two additions go into every request:

1. Give `thinking.display` the value `"updates"`.
2. Send the beta `thinking-display-updates-2026-08-18`. The display setting is in beta, so the beta accompanies each request, not only the first.

The interface then needs to show thinking blocks that have text.

**Whether the new model qualifies.** Compare the model ID with the supported list:

| Family | Model IDs |
|---|---|
| Fable | `claude-fable-5-2`, `claude-fable-5-1`, `claude-fable-5` |
| Mythos | `claude-mythos-5-2`, `claude-mythos-5-1` |
| Opus | `claude-opus-5-6`, `claude-opus-5-5` |
| Sonnet | `claude-sonnet-5-6`, `claude-sonnet-5-5` |

**What to keep.** Leave the code that renders text blocks in place. With the setting on, these models can still put a short remark in a text block, or skip an update altogether.